**Q: I swapped `claude-opus-5` for `claude-fable-5-2` and my extraction call now fails with a 400. It forces a specific tool. What happened?**

Claude Fable 5.2 rejects forced tool choice. Claude Opus 5 accepts `tool_choice` of type `any` or `tool` in the Messages API, but either one returns a 400 error on Claude Fable 5.2. The same break appears when moving from `claude-mythos-5` to `claude-mythos-5-2`.

There are two replacements. One is to set `tool_choice` to `{type: "auto"}`, tell the model explicitly to call the tool, and mark your tools `strict: true`. The other is to use JSON outputs. In an organization with customer-managed encryption keys, neither strict tool use nor JSON outputs is available for these two models, so use `auto` with the instruction and validate the input yourself.